**Reference: the default template of the law-student case-brief skill**

The case-brief skill in Anthropic's claude-for-legal law-student plugin first reads `~/.claude/plugins/config/claude-for-legal/law-student/CLAUDE.md` for the student's format, depth and learning-style preferences. When no format has been captured there, it falls back to this Markdown template:

```markdown
## [Case Name], [cite]

**Court:** [court, year]

**Facts:** [The facts that matter to the holding. Not every fact — the ones
the court relied on. Two to four sentences.]

**Procedural posture:** [How did this get here? Trial court ruled X, this
is an appeal from that. One sentence.]

**Issue:** [The question the court answered. Phrased as a yes/no question.]

**Holding:** [The answer. One sentence. Yes/no + the rule.]

**Reasoning:** [Why. The court's logic. This is where the law is. Three to
five sentences.]

**Rule:** [The rule you'd put in your outline. The portable takeaway.]

**Notes:** [Dissent worth knowing? Distinguishable on these facts? How
professor emphasized it?]
```

The bracketed prompts double as a standard for a good brief. Facts are restricted to those the court relied on. Procedural posture, meaning how the case reached this court, gets a single sentence. The yes/no issue is answered by a one-sentence holding that also states the rule. Reasoning has the largest sentence allowance, three to five, and Rule is what the student carries into the outline. Notes collects a dissent worth knowing, whether the case can be distinguished on its facts, and the professor's emphasis.

Below a horizontal rule, the template closes with a citation check. It warns that the case cite, quoted language and any supporting authority were generated by an AI model and have not been verified, and that "AI-generated citations are sometimes fabricated or misquoted." Students are told to look them up on Westlaw, CourtListener or their school's research tool before relying on them in a brief, memo, outline entry or exam answer.